The MCP Registry hosts metadata about Model Context Protocol (MCP) servers, and that metadata points to packages stored elsewhere. The code and binaries themselves sit in package registries such as npm, PyPI, and Docker Hub. As an example, a `weather-mcp` package could be published on npm, and an entry in the MCP Registry could map the "weather v1.2.0" server to `npm:weather-mcp`. The MCP Registry is currently in preview.